**Q: When I ask Claude to find Claude Academy courses on building MCP servers, what actually happens? I learn better from video, so can I tell which results have it?**

Claude calls `search_academy`, one of the Claude Academy connector's tools. It performs a keyword search across the courses, lessons, tutorials, and use cases on Claude Academy, Anthropic's free learning site. The search can optionally be limited to one kind of content or to one product. Results come back ranked, each with a link, and they say which pages include video, so you can pick those out. A prompt such as "Search Claude Academy for courses about building MCP servers and give me the links" uses this tool. The search covers English-language content only.